Suppose a chat service warms the Claude API prompt cache at worker boot, pays the cache-write charge, and still sees its first user request miss. One possible cause is a configuration mismatch. The warm-up call, sent with `max_tokens: 0`, may have omitted or changed the thinking or effort values that live requests send. Both values are rendered into the prompt, so the warm-up can end up caching a prompt that live requests never reproduce. The remedy is to give the `max_tokens: 0` call the same `thinking` and `effort` values as production.